The Claude Academy course "Deploying Claude Enterprise with Confidence" is meant for people who lead or assist with the rollout of Claude Enterprise at their company. Its intended learner is the one setting Claude up and also the one who will keep it running. The course applies at several stages: before provisioning, in the middle of a pilot, or during a rebuild of the setup.